The post-parity burndown prompt in Anthropic's Claude Code Migration Kit has Claude append one timestamped line for the step to `migration/cost-log.tsv`. If the file is absent, Claude creates it with this header, where `\t` stands for a tab:

```
step\ttimestamp\twall_clock_min\ttokens\tsubagents\tmodel
```

Rows are plain tab-separated values with no `key=` prefixes. Claude records real values where they are available and writes `unknown` where they are not.